**Quick and full setup in the corporate-legal plugin: a comparison**

The corporate-legal plugin, part of Anthropic's claude-for-legal GitHub repository, is configured by a setup skill called the cold-start interview. Before any question, the skill has Claude show a preamble of 3-4 short lines and then wait until the user chooses a path. The preamble describes the plugin as being for people who support M&A deals, board and corporate governance, public company compliance and entity management. Anyone outside those areas is pointed to `/legal-builder-hub:related-skills-surfacer`.

| | Quick setup | Full setup |
|---|---|---|
| Stated time | 2 minutes | 15 minutes |
| Basics | Role, practice setting, jurisdiction, module selection (M&A, board, public, entity management) | Builds on the quick setup |
| Materiality thresholds | Working defaults | The user's real thresholds |
| Document formats | Working defaults for issues memos, board minutes and disclosure schedules | House consent and minutes formats taken from seed documents |
| Further additions | None listed | Entity list and compliance cadence, deal-team briefing cadence, escalation matrix |

Seed documents are the user's own materials, such as an issues memo, minutes, consents and an org chart. They drive format extraction, the step in which the plugin picks up the user's house format. The skill warns that when these documents are skipped silently, every future output arrives in a generic template instead of the house format.

Choosing the quick path is not permanent. A user can move up to the full interview at any time by running:

```
/corporate-legal:cold-start-interview --full
```